**Supplying a Claude API key from the shell**

After creating a Claude API key, you can make it available to Anthropic's SDK and the `ant` CLI by placing it in your shell environment, where both tools pick it up on their own. An `export` covers just the session in which you run it, so a newly opened shell is not included.

```bash
export ANTHROPIC_API_KEY="sk-ant-..."
```

Replace the placeholder with your real key. The variable name that the SDK and CLI look for is `ANTHROPIC_API_KEY`.